Is it worth breaking a prompt cache to free only a few tokens? Claude API context editing (beta) lets you set a floor so that small clearings never happen. With a floor of 5,000 input tokens, an activation that could remove only 2,000 is skipped: the strategy is not applied. No floor exists unless you add one. The option is `clear_at_least` on `clear_tool_uses_20250919`, the tool result clearing strategy, and this example would be written `{"type": "input_tokens", "value": 5000}`.